Hassan, a finance engineer, connects a reporting server to Claude Code through MCP, the standard by which servers supply tools. Claude uses most of the server's tools without trouble, yet never calls one with a very long, auto-generated name. He assumes the connection is flaky and keeps restarting.

The likely cause is the name's length. A tool's full name combines the server and tool names, in a form such as `mcp__<server>__<tool>`, and the Claude API accepts at most 128 characters. When the full name is longer, Claude Code leaves that tool out of the tools it sends to Claude. The server's other tools keep working, which is why only one seems to be missing.

This is the behavior from v2.1.292 on; earlier versions sent the tool and the API rejected the request. Shortening the tool's name or the server's name addresses it.